**Could someone show me what an MCP server sends back for something like a code review prompt?**

This is a `GetPromptResult`, the object a Model Context Protocol (MCP) 2026-07-28 server returns as the result of a `prompts/get` request:

```json
{
  "resultType": "complete",
  "description": "Code review prompt",
  "messages": [
    {
      "role": "user",
      "content": {
        "type": "text",
        "text": "Please review this Python code:\ndef hello():\n    print('world')"
      }
    }
  ]
}
```

The `resultType` is `"complete"`, and the optional `description` reads "Code review prompt". The `messages` array has one entry with the role `user`, whose content is a text block asking for a review of a short Python function. In the full JSON-RPC response, this object is the value of `result`, alongside `jsonrpc` and `id`.